A colleague asks for "the system document" on Claude Fable 5.1, and the right link depends on what the colleague needs. If the goal is to learn about safety evaluations and deployment decisions, send the system card, https://www.anthropic.com/claude-fable-5-1-mythos-5-1-system-card, which Claude Fable 5.1 shares with Claude Mythos 5.1. If the goal is to see which prompt the model uses on claude.ai and in the Claude apps, send the system prompt page, https://platform.claude.com/docs/en/release-notes/system-prompts/claude-fable-5-1.